Testing a few times and tweaking is the middle option for checking a Claude prompt. The developer runs several tests and adjusts the prompt to handle a corner case or two. This improves on testing only once, but the application stays vulnerable, because users often behave in very unexpected ways that the developer has not considered.